# Questions and answers about organization invites in the Claude API

**Which call adds a person to an organization?**
Create Invite, at `POST /v1/organizations/invites`, invites a user to join the organization by email.

**Is the `anthropic-version` header needed?**
The endpoint accepts it as an optional string header.

**Can the request choose a seat tier?**
No parameter exists for that. On plans whose members come from a finite pool of purchased seats, the invite takes a seat automatically from the lowest tier with availability.

**Will an invite buy a seat when the pool is used up?**
It will not. With no free seat, the request fails with a 400 error.

**How can someone tell who sent an invite?**
The returned `OrganizationInvite` object has a `created_by` field, and its `type` names the kind of sender. An invite from a person looks like this:

```json
"created_by": {
  "type": "user_actor",
  "user_id": "user_01WxYzAbCdEfGhJkMnPqRsTu"
}
```

A service account appears as `service_account_actor` with `service_account_id`. Keys come in two forms: `admin_api_key_actor` with `admin_api_key_id` for an Admin API key, and `api_actor` with `api_key_id` for an API key.

**What appears when Anthropic sent the invite?**
The type is `anthropic_actor`. Its `email_address` field is always null, since Anthropic staff aren't named.

**Can `created_by` be empty?**
Yes, it is null if the sender isn't recorded. That differs from the Anthropic case, where `created_by` is an object and only the `email_address` inside it is null. Code should test `created_by` for null before reading its `type`.